**I set the permission policy to `auto` in Claude Managed Agents, so my client gets to look at every bash or file call, like my old Agent SDK hooks did. Right?**

No, `auto` doesn't give you that. Under `auto`, the server evaluates each call, and one that it judges safe runs without ever reaching your client. If you want to review every built-in tool call, which is how you replace `PreToolUse` / `PostToolUse` hooks on built-in tools, use `permission_policy: always_ask`.

The policy is set per tool in Claude Managed Agents (beta), and its values are `always_allow`, `always_ask` and `auto`. When a call pauses for your approval, your client responds by sending a `user.tool_confirmation` event.